A runtime language picker, a control that lets users choose their language while the application is running, should feed its value into Claude's system prompt. The application interpolates the selection into the prompt text and does not count on Claude to infer it from what the user typed. With Anthropic's Python SDK and Claude Opus 5.6:

```python
import anthropic

client = anthropic.Anthropic()
picked = "Indonesian"  # value from the language picker

message = client.messages.create(
    model="claude-opus-5-6",
    max_tokens=1024,
    system=f"Always respond in {picked}, regardless of the language the user writes in.",
    messages=[{"role": "user", "content": "How do I reset my password?"}],
)
```